An esports statistics site asked Claude to package its match-analysis routine as reusable instructions. The result defines win rate over a full paragraph and places the whole table schema in the middle of the workflow.

The draft is an Agent Skill, whose `SKILL.md` competes with other context once Claude loads it. Two review passes follow a draft from Claude A, the instance that helps author the Skill.

The first is for conciseness: look for explanations that are unnecessary and have them cut.

```text
Remove the explanation about what win rate means - Claude already knows that.
```

The second is for information architecture, meaning how the content is organized:

```text
Organize this so the table schema is in a separate reference file. We might add more tables later.
```

Claude reads additional files only as needed, so the schema no longer occupies the main `SKILL.md`.